A general counsel running a four-lawyer department juggles several kinds of corporate work in one quarter: reviewing an acquisition target's contracts, preparing closing paperwork, writing up board meetings, and remembering when each subsidiary's filings fall due. She wonders whether one add-on for Claude covers all of it.

The Corporate Legal plugin for Claude Cowork fits. It is one of twelve practice-area plugins for legal teams, and it does four things. It runs M&A diligence at scale with tabular review in which findings are cited. It builds disclosure schedules and closing checklists. It drafts board consents and minutes in house format. It tracks entity compliance deadlines across jurisdictions. She selects Add on the plugin to get its skills, including /diligence-issue-extraction and /tabular-review. If her admin manages plugins, it may not be available to her yet.